A flight-simulator debrief coach trims its history by dropping Claude's most recent reasoning before each request. The trim also runs right after Claude asks for a telemetry lookup, so the request that delivers the lookup's answer arrives without the reasoning that led to the call.

Add one exception to the trimmer. Preserved thinking on the Claude API lets an application leave out `thinking` blocks from the start of the history, from the end, or entirely, as long as the kept ones form an unbroken run. An assistant turn whose `tool_use` block (Claude's request to run a tool) still awaits its `tool_result` (the answer sent back) should nonetheless keep its thinking. Before trimming, have the coach check whether the latest assistant turn has a pending `tool_use`; if it does, send that turn with its thinking blocks intact alongside the `tool_result`.